**Q: What does `display: "titles"` do on Claude Opus 5.6, and can I show it next to the thinking summary?**

It turns on thinking titles. With `display: "titles"`, Claude Opus 5.6 can stream short titles that name what it's working on, which gives your interface something to show as progress.

You don't get both, because titles take the place of the thinking summary. That choice matters on this model: with `display: "summarized"`, Claude Opus 5.6 returns each summary only after the reasoning ends, while Claude Opus 5.5 streams it during the reasoning.

Thinking titles are in beta. They aren't exclusive to Claude Opus 5.6, as the beta covers Claude 4 and later models.